**A short glossary for self-hosted Claude Managed Agents**

Self-hosted Claude Managed Agents is the form of Claude Managed Agents in which your organization operates the server, the server's database, and the sandboxes. You request access through your Anthropic account team. The terms below come up whenever someone asks where data travels.

**Worker.** A program that takes work from the server and runs the agent's shell and file tools inside a sandbox.

**Sandbox.** The container, VM, or other environment that a worker runs in. The network access that you allow the sandbox is the network access that the worker has, and every command that an agent runs through the worker has the same access. The server's fixed list of outbound destinations describes the server alone and places no limit on workers.

**Inference provider.** The service that answers the server's model calls. The Claude API is the default, and you can configure another provider. The server opens a direct connection to Anthropic only when the provider is the Claude API. With Microsoft Foundry, the server connects to Microsoft Foundry instead, although Anthropic still operates the model and processes the calls.

**Model call.** A request from the server to the inference provider. Each one carries the conversation so far: prompts, tool inputs, and tool results. If a worker runs a shell command and its output comes back as a tool result, that output is part of what later calls send to the provider.

**Egress gateway.** A component that you can choose to run. It connects to the hosts that you list for it and sends those hosts the credential values that you store for them. Its connections are its own and are not covered by the server's destination list.